**How much trust a claude.ai plugin gets in the terminal**

In a terminal session, Claude Code extends the trust level of a marketplace plugin you installed to plugins that arrive from your claude.ai account. Their hooks, MCP servers, and LSP servers load, and so do their skills and agents. This description covers terminal sessions specifically. The plugins treated this way are called synced plugins, and their ids take the form `<name>@synced`.